Two support teams can be involved in a Claude Platform on AWS issue, and each response gives you an identifier for both. For Anthropic support, quote the secondary ID found in the `request-id` header. For AWS support, or for an investigation with AWS tools, quote the primary ID, which is indexed in CloudTrail and arrives in the `x-amzn-requestid` header. Both values are in the response headers of the same call.